**Finding Slack and Claude Science usage by product**

Someone using the Claude Science plugin in chat or Cowork may have that use reported under `chat`, `cowork` or `chat_cowork_unified` in the beta organization Analytics API of the Claude platform, and not under `science`, the value that stands for Claude Science. The Claude product in Slack, called Claude Tag, is identified by `claude_tag`, spelled with an underscore. Both `science` and `claude_tag` are values of the type `BetaAnalyticsUsageCostProductFilter`.